**I'm new to all this. If I tell Claude to remove a phrase from one of my outreach drafts, what is it meant to do with that feedback?**

Under the outreach-composer skill in Anthropic's small-business plugin, Claude is told to do three things when an owner corrects a draft. It applies the edit, it writes the correction into the shared voice profile (the record Claude reads before drafting so that it sounds like the owner), and it says that it has done so. The skill's sample wording for that last step is:

```
Cut it, and noted it in your voice profile so it won't come back.
```

Fixing only the current draft and moving on is what the skill marks as the bad response, since an owner who keeps making the same correction concludes the skill isn't learning.